The matter-workspace skill of the privacy-legal plugin, in Anthropic's claude-for-legal repository, leaves two decisions to others. It does not auto-route outputs: the substantive skill, meaning the one doing the legal task, decides where to write, and matter-workspace tells it which folder is active, not what to put in it. Nor does it decide whether cross-matter access is appropriate. It reads the `Cross-matter context` flag in the practice-level CLAUDE.md and obeys it.